Nadia sells hand-poured candles on Etsy and has let a month of customer feedback pile up unanswered. She wants each buyer to get a response that sounds like her, and she has little time in the evenings to write them all.

Review Replies for Etsy is a plugin in the Claude marketplace built for this job. Its listing, at claude.com/marketplace/plugins/review-replies-for-etsy, says it helps sellers write replies to Etsy reviews in their own voice. According to that listing, Claude reads the seller's recent reviews and drafts a polite answer for each one. It also helps with bad reviews and shows what buyers praise or complain about most. Nadia can use the "Add to Claude" button on the listing page, then ask Claude to go through her recent reviews and draft the answers.